A dental hygienist is planning a trip in the spring and needs to know how much paid time off she has left. Her practice uses Paycor, so a general explanation of leave rules would not help her. She needs the number from her own records.

The Paycor WISE Assistant plugin for Claude, which brings Paycor's AI-powered WISE Assistant into Claude, has a skill meant for this kind of question: `ask-wise`. The skill's description says it should be used whenever a user asks an HR, payroll, benefits, time or employee-data question that should be answered from their Paycor data. Checking a PTO (paid time off) balance is one of the examples it gives, and so is the phrase "ask WISE". With the plugin added, she can ask Claude to check her PTO balance, or word the request as "ask WISE".